**How to find starting material for a web app on Zoom Video SDK**

These steps follow the pointers in `build-zoom-video-sdk-app`, the Video SDK reference skill of the Zoom plugin for Claude. They suit a developer building a custom video session that runs in the browser.

1. **Open the web guide.** The skill describes the Web Video SDK as JavaScript/TypeScript and documents it in `web/SKILL.md`.

2. **Pick the example that matches your framework.** React developers can read `web/examples/react-hooks.md`, which covers the official React hooks library. For Next.js or Vue/Nuxt, integration patterns are in `web/examples/framework-integrations.md`.

3. **Look at an official sample.** The skill lists repositories published by Zoom under github.com/zoom:
   - `videosdk-web-sample` is the Web sample, and `videosdk-web` is listed as Web NPM.
   - `videosdk-nextjs-quickstart` is the Next.js entry.
   - `videosdk-zoom-ui-toolkit-web` and `videosdk-zoom-ui-toolkit-react-sample` relate to the UI Toolkit, the low-code option of pre-built components.
   - `VideoSDK-Web-Telehealth` is the telehealth sample.

4. **Cover authorization.** Joining a session takes a signature, which is a JWT used for authorization. The auth sample in the skill's list is `videosdk-auth-endpoint-sample`.

5. **Join, then get the media stream.** The skill's NPM quick start looks like this, and `getMediaStream()` works only after `join()`:

```javascript
import ZoomVideo from '@zoom/videosdk';

const client = ZoomVideo.createClient();
await client.init('en-US', 'Global', { patchJsMedia: true });
await client.join(topic, signature, userName, password);

const stream = client.getMediaStream();
await stream.startVideo();
await stream.startAudio();
```

6. **Go to Zoom for the rest.** The official docs that the skill links are at https://developers.zoom.us/docs/video-sdk/, and the developer forum is at https://devforum.zoom.us/.